# Briefing for Tool Builders: Bundling the claude-api Skill

**Audience.** This briefing is for teams building a coding agent or another tool in which developers write Claude API code.

**What is on offer.** Anthropic's claude-api skill is open source at anthropics/skills, and any coding agent can bundle it so that its users get expertise around the Claude API.

**Setup and upkeep.** Anthropic publishes a bundling guide that covers the setup in about 20 lines of CI (continuous integration). Anthropic says the skill then stays current automatically.

**What users receive.** The skill holds details that make Claude API code work well. Examples include when prompt caching should be applied, which parameters differ from one model generation to the next, and which agent pattern matches a particular job. Anthropic lists the outcomes as fewer errors, better caching, cleaner agent patterns, and smoother model migrations.

**Statements from two companies that bundle it.** CodeRabbit pointed to what it observes in code review: "At CodeRabbit, we review millions of PRs a week and see how often stale API knowledge causes production issues." It said the skill keeps Claude current as SDKs change, which leaves developers who build agents with fewer surprises at review time.

Warp framed the benefit around keeping developers in the product. Its position was that looking up Claude API parameters or caching rules should not require leaving Warp. The company said: "With the Claude API skill built in, that knowledge is already there, so engineers stay in flow and ship faster."